Molecules and their associated data are the most valuable intellectual property of life science companies, and protecting them was a key factor when Benchling, which holds such data for its customers, picked an AI model. Its platform runs on Amazon Web Services, so it wanted models that stay in the AWS cloud under the same security as the rest of the product. That arrangement, co-founder Ashu Singhal said, "dramatically increases our customers' trust in adopting AI." Anthropic's case study says the choice that kept AI inside the secure AWS environment was Claude in Amazon Bedrock.